**`kubectl -n cma scale deployment cma-dispatcher --replicas=1`**

This command sets the `cma-dispatcher` deployment to one replica, and it is the remedy for a stalled Helm upgrade during egress gateway setup in self-hosted Claude Managed Agents on Kubernetes. Use it when the upgrade that turns on the sandboxes' side stops on a conflict over `.spec.replicas`, and then repeat that upgrade:

```bash
kubectl -n cma scale deployment cma-dispatcher --replicas=1
helm upgrade cma kubernetes/chart --namespace cma -f cma-values.yaml --wait
```